Tomás is applying for a summer internship at a marketing agency. His résumé says that he completed "AI Fluency for students" on Claude Academy, and the application form has a field for supporting evidence. His first idea is to photograph his laptop screen, though he knows that a recruiter has no way to check a photo.

The course's completion badge solves this. Tomás passed the final quiz with a score of at least 80%, so the badge was added to his account. He can view it there, and he can share a verifiable link to it. He pastes that link into the application field in place of the photo, which gives the recruiter something that can be verified rather than an unsupported line on a résumé.